**Claude now only works in our three approved channels. Can I also decide who gets to use it there and keep costs in check?**

Yes, Claude Tag has a control for each. To cap what a channel spends, set a per-channel spend limit. To control who can use Claude, an Owner turns on the restriction toggle under **Access** on the **Advanced** tab of **Claude's access > Channels > Slack**.

On Enterprise, the toggle is **Restrict to roles with Claude Tag access**, which admits only members whose role grants **Claude Tag in Slack**. On Team, it's **Restrict to your organization**, which admits only Slack users with a Claude account in your organization, though it doesn't always require sign-in in Slack Connect channels. The toggle applies to channels and DMs alike.